The self-hosted Agent Proxy for Claude Code (public beta) carries the traffic of sessions that run on self-hosted runners, but it leaves three groups of paths open. The first is the Anthropic API, which a session can reach directly wherever the runner egress rule, the rule that limits runners' outbound traffic, allows it. The second is the runner's own secret, environment, and files. The third covers DNS, the cloud metadata server, and, in Kubernetes, a pod's own node. Administrators plan for each of these paths on its own, because the proxy closes none of them.